**Why did my short-term Bedrock token for Claude stop working before 12 hours?**

*I thought a short-term Amazon Bedrock API key always gave me a full 12 hours. It also failed when I tried another region.*

Twelve hours is an upper limit. A short-term bearer token (AWS calls it an Amazon Bedrock API key) expires at 12 hours or at the end of the AWS session that generated it, whichever arrives first. If that session closed earlier, the token ended with it.

The region failure is expected as well: a short-term token is valid only in the AWS region where you generated it. Its permissions are those of the IAM identity that generated it, so that identity determines what the token may do when calling Claude in Amazon Bedrock on `bedrock-mantle`.